Access Transparency has three triggers on Claude Platform and on Claude Models on Google Cloud (Anthropic managed). For a given workspace, it turns on when you turn on Enterprise Frontier Safeguards (EFS, in beta), attach a customer-managed key, or turn off Anthropic Human Review. It then records Anthropic personnel access to the data it covers, and it can't be turned off. Different rules hold in an organization that carries the traffic of customers to whom you offer EFS.